The LSEG plugin is a partner-built finance plugin that gives financial professionals direct access to LSEG's market data and analytics from within Claude. Anthropic's announcement lists four uses: building DCF (discounted cash flow) models with live yield curves, drafting morning notes with real-time news, rebalancing portfolios with current cross-asset pricing, and analyzing deals with actual financing economics. It is available for users with active LSEG data entitlements.